For use cases where rapid responses were critical, developers working in Sourcegraph's AI coding assistant Cody could pick what Anthropic's Sourcegraph case study called Anthropic's fastest model, Claude 3 Haiku. For industry-leading coding abilities and long-context recall accuracy, in the case study's description, Cody Pro and Enterprise users could turn to the model it presented as Anthropic's most powerful, Claude 3 Opus.